Seven checks come before a contract is sent for e-signature in Anthropic's legal plugin. The document must be final and agreed, with no open redlines. Every exhibit and schedule must be attached. Signature blocks must carry the correct legal entity names and must match the authorized signers. Dates must be correct or left blank for the execution date. Any required internal approvals must be in hand, and appropriate counsel must have reviewed the document. Together these form the pre-signature checklist of the /signature-request skill in anthropics/knowledge-work-plugins.